Notion uses environment variables in Claude Managed Agents vaults to roll out the Notion CLI alongside its MCP tools. The CLI adds file-upload capabilities to its agents. Notion says the approach met its security team's strict guidelines by ensuring sensitive API tokens are never handed to agents.